How many people are booked above 100%, and how many weekly hours the team has in total, allocated and free, appear in the Capacity Summary:

```markdown
- **Total capacity**: [X] hours/week
- **Currently allocated**: [X] hours/week ([X]%)
- **Available**: [X] hours/week ([X]%)
- **Overallocated**: [X people above 100%]
```

Just above it, a Current Utilization table breaks weekly capacity, allocated and available hours and a utilization percentage down by person or role. Both belong to the output template of the `/capacity-plan` skill in Anthropic's Operations plugin.